**How to Remove a Member Through Anthropic's Organization Users API**

These steps cover removing a person from an organization with the Remove User endpoint of Anthropic's organization API.

1. Send the request. Use the `DELETE` method and put the member's user ID in place of `{user_id}`:

```
DELETE /v1/organizations/users/{user_id}
```

2. Handle the last-member error. If the user is the organization's only member, the removal does not go through. The error is `cannot_remove_last_member`, with HTTP status 400. Its `details` field holds a `CannotRemoveLastMemberErrorDetails` object, which contains the error code:

```json
{ "error_code": "cannot_remove_last_member" }
```

The fix is to add another member to the organization before removing this one.

3. Read the removal response. The `UserRemoveResponse` object has a `type` field that names the deleted object type. For Users this is always `"user_deleted"`, which is also the field's default. The `user_id` string holds the ID of the User.

4. Take the ID from the right field. `UserRemoveResponse` also has an `id` string that holds the ID of the User, but `id` is deprecated and `user_id` should be used instead. The two fields always have the same value, so code that switches from `id` to `user_id` reads the identical ID.